**Output-format instructions for code-based grading**

Output-format instructions are prompt lines that spell out exactly what shape a response should take. The Claude Academy course "Claude with Google Cloud's Vertex AI" recommends making them specific to get better results in code-based grading, where responses should contain only the requested code type and must parse correctly. Its example lines are:

```
* Respond only with Python, JSON, or a plain Regex
* Do not add any comments or commentary or explanation
```